**Q: Trying to decide what to connect first. Which tools does Anthropic's knowledge-work-plugins sales plugin use for which jobs?**

The CRM appears in every job. With connected tools, the mapping is:

- **Summarizing a call and following up:** call recorder, email, CRM, chat
- **Pipeline review and forecast:** CRM
- **Account research:** data enrichment, CRM
- **Call prep:** calendar, CRM, email, call recorder
- **Drafting outreach:** email, CRM, sales engagement
- **Updating the CRM:** CRM
- **Booking meetings:** calendar, CRM

Email serves call summaries, call prep and outreach. The calendar serves call prep and booking, and the call recorder serves call summaries and call prep.